An empty token lookup can turn into a charge on your own account. With Claude Platform Linked billing (beta), code typically fetches a customer's OAuth access token and then builds an Anthropic SDK client with it, as in Python's `anthropic.Anthropic(auth_token=customer_access_token)`. Should the lookup come back with nothing, halt before that line runs. The risk is credential fallback: given a null token, the SDK might use your credential in its place.